**Q: Just cloned anthropics/terraform-provider-anthropic. How do I get from here to a working binary?**

Run two scripts that come with the repository, in this order:

```sh
$ scripts/bootstrap
$ scripts/build-provider
```

Together they set up the repository for development: they install all the required dependencies and build the Anthropic Terraform provider binary. The binary ends up in the root directory of the repository, so look for it there once the build finishes. Have Go and the Terraform CLI installed before you start, since those are the two prerequisites for working on the provider.